Lucía maintains a word counter that runs inside Claude Code and shows the length of whatever is waiting to be sent. She wants the count to update when someone brings back an earlier message or undoes an edit, not only when they type.

The `prompt.change` hook, added in Claude Code 2.1.300, covers those cases for mods (add-ons that react to Claude Code events through hooks). It is raised when the text in the prompt box changes without a typed edit. The changelog names four triggers:

- a recalled history entry
- a clear
- an undo
- a plugin's fill

By handling `prompt.change`, Lucía's mod can recount whenever one of these four events alters the box, even though nobody typed an edit.